The Binder Gauntlet back-tests, recorded in `backtests.md` in Anthropic's `anthropics/life-sciences` repository, include a three-program screen on PD-L1. The screen kept all thirteen public negatives below 0.25 and found natural and engineered PD-1. It missed the binding domains of three of the four marketed anti-PD-L1 antibodies tested, and it could not tell a micromolar partner from a picomolar one. The guide tells users to expect designed helical miniproteins to score above real binders on this screen, because of how they are built.